Stopping an active Ralph loop in Claude Code comes down to removing the loop's state file, which the Ralph Loop plugin's help command identifies as `.claude/.ralph-loop.local.md`. The plugin supplies a command for the job. It first looks for an active loop state file, then removes that file, and finally reports the cancellation with the iteration count. The command is typed as follows:

```
/cancel-ralph
```